After a weak quarter, a portfolio manager sees that a client's account trails the yardstick agreed in writing but beats a different one. He is tempted to show the more flattering comparison in the report.

The client-report skill in Anthropic's anthropics/financial-services repository tells Claude not to choose that way. Its note reads: "Benchmark selection matters — use the benchmark from the IPS, not whatever looks best". A benchmark is the index or blend that a portfolio's results are compared with, and the IPS is the investment policy statement.

The choice is made in the skill's first step, where the options are the S&P 500, a 60/40 blend or a custom benchmark matching the IPS. It then shows up in several tables: the benchmark and +/- rows of the household summary, the benchmark column by account, and the benchmark % column of the allocation overview.